A new technical lead, Farid, inherits three AI projects: customer replies that must pass a written checklist, a review job that splits into short checks, and a large migration of separate services running side by side for a long time. He needs a quick match for each.

The summary table in Anthropic's post "Multi-agent coordination patterns: Five approaches and when to use them" (April 10, 2026) covers all three. Quality-critical output with explicit evaluation criteria calls for Generator-Verifier, where one agent drafts and another accepts or rejects with feedback. Clear task decomposition with bounded subtasks calls for Orchestrator-Subagent, where a coordinator dispatches short, focused work. A parallel workload of independent, long-running subtasks calls for Agent Teams, whose workers keep context across many steps. Farid's replies, review job and migration map to those three in that order.